**Which key field to read when building an Access Transparency log verifier**

Different verification tasks on the beta Access Transparency transparency log (Anthropic's Compliance API) call for different fields of the keys at `GET /v1/compliance/transparency_log/keys`. Deciding whether a key is usable, and passing over it if not, relies on `algorithm`, with values like `ml_dsa_65` and `ecdsa_p256_sha256`. Loading a base64 DER `SubjectPublicKeyInfo` uses `public_key`. The SHA-256 of that DER structure, written as 64 lowercase hex digits, is in `fingerprint`. Matching a signature line uses the 8 lowercase hex digits of `key_hash`. The C2SP note-verifier form `<origin>+<key_hash>+<base64 key>` is in `verifier_key`. All five fields belong to every `log_keys` entry.